**Q: RAM and disk sizing for Claude Desktop on Windows, Claude for Government deployment?**

Plan for at least 8 GB of memory per device and about 20 GB of free disk space. The free space has to be on the drive that holds `%LOCALAPPDATA%`, because Cowork, the agentic workspace in Claude Desktop, keeps its workspace there. A large second drive does not satisfy the requirement if `%LOCALAPPDATA%` lives on a nearly full one, so check that specific drive when you inventory devices. On a machine with less than 8 GB of memory, Cowork tasks can run slowly or fail.